**Q: For the shopping agent in Claude Commerce Agents, I assume I add a user id argument to each tool so the backend knows whose cart it is. Correct?**

No. In Anthropic's anthropics/commerce-agents repository, no route and no tool argument ever carries a user id. Identity is bound once, at session start. Your host application authenticates the caller and starts a session with the principal it resolved, meaning the identity the session acts for. For the shopping agent the principal is a customer id. For the merchant agent it is a merchant id together with an operator. Every backend method receives that session object and reads the identity from it.